Suppose a support bot already fetched the relevant help articles before calling Claude, while a second bot searches only when its custom tool is invoked. Both designs work with the Messages API. The first bot puts its articles directly in the user message; the second sends them back within the tool result. Either way the carrier is a `search_result` content block. One rule is specific to tool results: once a `tool_result` content array holds a search result, every block in it must be one too, or a validation error is returned.